Build from connectors fills in a Claude design system when the brand is kept in a design tool, a shared drive or a wiki that is connected to Claude. Claude checks which connectors have brand or design work in them, says which it found and offers to build from that. With nothing connected, Claude asks a few short questions about the brand and drafts from the answers. Design systems are in beta on Pro, Max, Ultra, Team and Enterprise plans and unavailable on Free.